A developer evaluating a plugin for her agency wants to understand its internals. She has two questions: what does it actually search for on each platform, and how does it decide that one document matters more than another?

The plugin is Tribe AI's Brand Voice for Claude Cowork. Its discover-brand skill, which finds brand materials across connected platforms, points to two reference files for detailed discovery patterns and algorithms.

Her first question is answered by `references/search-strategies.md`. It holds platform-specific search queries, query patterns by platform, and tips for maximizing discovery coverage.

Her second question belongs to `references/source-ranking.md`. That file contains source category definitions, ranking algorithm weights, and triage decision criteria. Triage is the phase of discovery in which the agent categorizes and ranks the sources it has found, before retrieving and extracting from the top ones.